**Two layers for restricting where a browser agent goes**

Keeping a Claude browser agent on approved sites takes work in two places. Traffic that starts inside the browser, meaning a page's own requests, redirects, and pages opened by clicking links, has to be intercepted by your driver, the code that operates the browser. Explicit `navigate` calls to a URL get a separate check that the SDK runs first, and that check sees no other traffic. It is the `url_policy` option (`urlPolicy` in TypeScript) of the beta browser toolset in the Python and TypeScript SDKs.

```python
MyBrowser(backend, url_policy=url_policy)  # MyBrowser is your driver class
```